"Does one document cover both of our version 5 models?" asks the newest hire at a car dealership software vendor. Their product writes vehicle listings with Claude Sonnet 5 and trade-in summaries with Claude Opus 5, and the team notes contain a single Anthropic link, which names only Opus.

The answer is no, because each model has a system card to itself. A system card is Anthropic's detailed documentation of a Claude model. The Claude Opus 5 System Card lives at https://www.anthropic.com/claude-opus-5-system-card and documents Claude Opus 5. The Claude Sonnet 5 System Card is a different document, found at https://www.anthropic.com/claude-sonnet-5-system-card, and documents Claude Sonnet 5.

The new hire adds the second link to the notes. Both cards appear as separate entries on the Claude Platform "Model cards" page.